Ben Lafferty, a Staff Engineer on Shopify's Assistants team, had Claude Opus 4.6 port a large library from TypeScript to Ruby for an internal prototype during early access. In Anthropic's February 9, 2026 article, he said the model "created a shim to run against the existing test cases in the repo, then ported over almost the entire spec in one shot while validating against the original test set."